"Where do I switch this on?" asks a bookkeeper-turned-coder whose invoice-sorting macro talks to Claude with plain HTTP calls and no SDK. She wants to try an experimental feature and can't find a setting for it.

On the Claude API, the switch is one extra request header, `anthropic-beta`, whose value is the name of the beta feature. It sits beside the headers that the macro already sends:

```http
POST /v1/messages
Authorization: Bearer YOUR_API_KEY
anthropic-version: 2026-10-21
anthropic-beta: BETA_FEATURE_NAME
content-type: application/json
```

`BETA_FEATURE_NAME` is a placeholder. The exact string comes from the documentation of the feature she wants, and she should copy it unchanged: an invalid name, or a beta that her organization has no access to, returns a `400` error. Because the feature is in beta, it may later change, be deprecated or be removed.